**Sequential or tightly coupled work in Claude Code**

When steps must happen in order, when edits land in the same file, or when the pieces of a job depend heavily on one another, one Claude Code session or its subagents will handle the work more effectively than a group of separate instances. Such a group brings coordination overhead and significantly higher token use, and it performs best when its members can proceed without relying on each other. The group option is the experimental feature named agent teams.